If a Claude Cowork project built from a local folder has left the projects list as a local entry and now lives in the user's Claude account under the same name, it has gone through an automatic move. Claude Desktop performs this move for projects created from a folder on the computer. Team and Enterprise users see it after Chat and Cowork unified is on for them, while for Pro, Max, and Ultra plans it takes place in Claude Desktop.